A research software developer is writing a small script to show where each part of a drafted protocol is stored, how many participants are planned and which regulatory route applies. The example template for `waypoints/02_protocol_metadata.json` in Anthropic's clinical trial protocol skill (life-sciences GitHub repository, Step 4) shows the fields he needs:

```json
{
  "enrollment_target": "[from sample size calculation: adjusted_n_total]",
  "regulatory_pathway": "[IDE or IND]",
  "waypoint_files": {
    "foundation": "02_protocol_foundation.md",
    "intervention": "03_protocol_intervention.md",
    "operations": "04_protocol_operations.md"
  }
}
```

The `waypoint_files` object maps three keys, foundation, intervention and operations, to the files holding the protocol's sections. The value of `enrollment_target` comes from `adjusted_n_total` in the sample size calculation. The field `regulatory_pathway` holds either IDE (Investigational Device Exemption) or IND (Investigational New Drug). The bracketed text is a placeholder in the template, so his script should read the values from his own project's file.